**How can a viewer tell a half-finished caption from a finished one in the Zoom plugin's React example?**

Styling makes the difference visible. The `LiveTranscription` component for the Zoom Video SDK for Web prints each caption as the speaker's display name in bold, then the text. The row gets the class `final` or `interim` according to the entry's `isFinal` field:

```typescript
<div
  key={`${entry.timestamp}-${index}`}
  className={`transcription-entry ${entry.isFinal ? 'final' : 'interim'}`}
>
  <span className="speaker">{entry.displayName}:</span>
  <span className="text">{entry.text}</span>
</div>
```

Its `<style jsx>` block turns interim captions, the ones still updating, gray and italic:

```css
.transcription-entry.interim {
  color: #888;
  font-style: italic;
}
.speaker {
  font-weight: bold;
  margin-right: 5px;
}
```